**What the Compliance API returns when you download an Artifact**

The Compliance API reads an Artifact's content through Download Code Artifact Content, `GET /v1/compliance/apps/code/artifacts/{artifact_id}/content`. The endpoint streams the current content as the response body in chunks and sends no `Content-Length` header. The shape of the body depends on the Artifact's `artifact_type` and on the query parameter `multi_file_format`, whose only value is `zip`.

A Claude Doc (`claude_docs`) downloads only with `multi_file_format=zip`. Its text arrives as Word files, one per text tab in tab order, named `NN-<tab id>.docx` with `NN` starting at `01`. A Doc with one text tab yields just `01-document.docx`.

A Claude Sheet (`claude_sheets`) needs the same parameter. Its ZIP holds one file, `01-<id>.xlsx`, where `<id>` is an opaque identifier. All tabs are present, plus a hidden tab of dropdown options when the Sheet has dropdowns. Charts, conditional formatting and comments are among the things left out. Neither a Doc's ZIP nor a Sheet's ZIP has a `files.json` index.

Every other Artifact downloads as its latest version. With `multi_file_format=zip`, a latest version of more than one file becomes a ZIP of those files. Content stored outside a version's files, such as data saved during use or separately uploaded files, is absent from a single-file download and is in a ZIP only if `files.json` lists it.

Claude Data dashboards (`claude_dashboards`) and Claude Motion films (`claude_motion`) add `files/_data.jsonl` to the archive. A dashboard's file has its page, queries, editor-saved rows and saved query results. A film's file has its code, text, editors' changes and a list of media files. It holds current content only, which can change without a new version. Earlier versions, dashboard drafts and other film variants are omitted, and it can contain material a film doesn't show.